A saving of 32% on a long agent session, and little or none on a 20-issue one: Anthropic recorded both outcomes for a single Claude API feature, in issue-triage runs on an earlier Claude model without preserved thinking. The feature was automatic compaction, which uses a threshold to keep a loop from dragging its entire history along. A session has to be long enough to need compaction before it pays, so a brief job is a poor candidate for it.